Consider a developer who wants compaction summaries on the Claude API to be shorter and supplies a one-line request saying so, assuming the built-in summarization prompt still applies underneath. It does not. The custom text replaces the default entirely, so the developer must write it to retain the same task-critical state that the default prompt would have preserved. The setting that behaves this way in compaction, the server-side summarize-and-continue edit, is the `instructions` string.